How someone authenticates to Claude Code determines how they are labeled in an organization's daily usage data. Developers who use OAuth, the most common method, are listed by email: the record holds `email_address` under the type `user_actor`. Those who use an API key are listed by the key's name, held in `api_key_name` under `api_actor`. A report that groups usage by person therefore has to handle both forms. Both are carried in the `actor` field of records returned by the Claude Code Analytics API, part of Anthropic's Admin API.